**Q: I built a memory tool that never reaches outside its own store. I left `openWorldHint` out, assuming it's off unless I turn it on. Is that right?**

It's the other way around. In the TypeScript Agent SDK, the `openWorldHint` tool annotation defaults to `true`, which says the tool interacts with external entities, as a web search tool does. A value of `false` says the tool's domain is closed, and a memory tool is the typical example of that. For your tool, set it explicitly in the `extras` argument, the fifth argument of `tool()`:

```typescript
{ annotations: { openWorldHint: false } }
```

Like the other `ToolAnnotations` fields, `openWorldHint` is an optional hint, and clients should not base security decisions on it.